An admin who wants to roll out products such as Claude Code or Claude Cowork gradually does not have to turn them on for everyone at once. The admin can choose the groups and custom roles that get them, which supports the rollout Anthropic recommends: one team first, a look at the results, and then further departments one at a time. In Claude Enterprise this control is called access gating.